A venture investor is reading a startup's projections. The company sold shares before its first modeled year and plans another round later, and she wants to confirm that both amounts were carried through the model.

The 3-statement-model skill's formula reference, in Anthropic's anthropics/financial-services repository, has two equity checks for this:

```
Equity Raise Tie-Out:   = ΔCommon Stock/APIC (BS) - Equity Issuance (CFF)  (must = 0)
Year 0 Equity Tie-Out:  = Equity Raised (Year 0) - Beginning Equity (Year 1)  (must = 0)
```

The Equity Raise Tie-Out suits the later round. It takes the change in Common Stock/APIC (additional paid-in capital) on the balance sheet (BS) and subtracts Equity Issuance in cash from financing (CFF). The Year 0 Equity Tie-Out suits the initial sale, subtracting Beginning Equity in Year 1 from Equity Raised in Year 0. Both differences must equal 0.